The clinical-trial-protocol skill in Anthropic's anthropics/healthcare repository includes a verification stage right after concatenation in Step 5. It tells Claude to read `protocol_complete.md`, the joined protocol, and confirm four things: the file is readable, it contains all 12 section headers, no content is missing or truncated, and proper markdown formatting has been preserved. The headers to look for run from `# 1. STATEMENT OF COMPLIANCE` to `# 12. REFERENCES`.